**The accessibility skill in the Tumblr Posts Skills plugin just checks alt text, right?**

No, alt text is one of five things it looks at. The skill is called tumblr-accessibility-review, and it belongs to Tumblr Posts Skills - Automations.app, a plugin in the Claude marketplace on claude.com. The plugin's listing says the skill reviews both Tumblr text and Tumblr media. The review covers accessible structure, alt text, transcripts, contextual tags and mature-content labels where those labels are applicable. A post made only of text is therefore within its described scope, since structure, tags and labels are on the checklist alongside the media items.